**How do I hand an outsider's email to Claude through a tool?**

*My inbox tool returns email bodies to a Claude agent on the Messages API while other calls are still running through async tools. Return the raw body?*

Add a statement of origin. Async tools leave calls at `status: "running"` until you send their results, and during that time other text can resemble the pending result. When a tool result passes on third-party text, your code should add to that result where the text came from. In Python, your own helper could be:

```python
def label_email(body: str) -> str:
    return "Body of an email from an outside sender:\n" + body
```

Put the labeled text in the `tool_result` block. Labeling lowers the prompt injection risk without removing it.